**Authenticating to a Zoom live media stream**

Opening and authenticating a Zoom Realtime Media Streams (RTMS) socket takes three values, and all of them come in a webhook payload:

```javascript
const { server_urls, stream_id, signature } = payload;
connectToRTMS(server_urls[0], stream_id, signature);
```

The first URL is the address for a `ws` WebSocket. The other two go into the message sent once the `open` event fires:

```javascript
ws.send(JSON.stringify({
  type: 'auth',
  stream_id: streamId,
  signature: signature
}));
```

In the Zoom plugin's example, from Anthropic's knowledge-work-plugins repository, the values are read inside an `app.post('/webhook')` handler that returns status 200. The event it checks for is `meeting.rtms_started`.